**MCP error codes: which numbers mean what?**

The Model Context Protocol (MCP), specification version 2026-07-28, builds on JSON-RPC 2.0. For general protocol failures it uses the standard JSON-RPC 2.0 codes, which are `-32700` and `-32600` to `-32603`.

JSON-RPC 2.0 also reserves `-32000` to `-32099` for implementation-defined server errors, and MCP divides that range in two:

| Sub-range | Purpose |
| - | - |
| `-32000` to `-32019` | Legacy codes, allocated by implementations before the policy was introduced |
| `-32020` to `-32099` | Reserved for the MCP specification |

No new codes can be allocated in the legacy sub-range, and only the MCP specification defines codes in the reserved one. New codes for purposes the specification doesn't define SHOULD fall outside `-32768` to `-32000`.